**Worked example: a symlinked dotfiles repository in Claude Code's auto mode**

A developer keeps her configuration in `~/dotfiles`. Her Claude Code user settings file, `~/.claude/settings.json`, is a symbolic link to `~/dotfiles/claude-settings.json`. She works in `auto` mode, where a classifier model reviews actions and decides on writes to protected paths, the paths that hold repository state and Claude's own configuration.

**Write 1: `~/dotfiles/claude-settings.json`.** When a user, project, or local settings file is a symbolic link, the file it points to is protected. In modes that route protected-path writes to the classifier, a write to this file prompts her instead, even when an allow rule matches. Had the link pointed to a path that is itself a settings file path, such as `.claude/settings.json` in another folder, the write would go to the classifier like other protected-path writes.

**Write 2: `.zshrc`.** This is a protected file, so the classifier decides. The same goes for `.zprofile`, `.zshenv`, `.zlogin`, `.zlogout`, `.bashrc`, `.bash_profile`, `.bash_login`, `.bash_aliases`, `.bash_logout`, `.profile`, `.envrc`, `.gitconfig`, `.gitmodules`, `.devcontainer.json`, `.mcp.json`, and `.claude.json`.

**Write 3: `shell-config`, a link to `.bashrc`.** The requested path isn't itself protected, but Claude Code's symlink check resolves it to a protected one. In the modes that use the classifier for these writes, that combination prompts her instead.

**Her attempted shortcut.** She adds `Edit(.claude/**)` to `permissions.allow`. The outcome for protected writes stays the same, because the safety check runs before Claude Code evaluates allow rules from settings files. That is so whether the entry is in `~/.claude/settings.json` or `.claude/settings.json`.